Android-MCP, an open-source MCP server that bridges AI agents and Android devices, advertises a feature called "Bring Your Own LLM/VLM." LLM stands for large language model and VLM for vision-language model. The Claude marketplace listing explains the feature in one sentence: "Works with any language model." By that account, the user chooses which model drives the server.